To adjust one rate limit of a workspace from Go, pass the rate limit's ID as the string argument. Passing the workspace ID in that position is a mistake, even though the path, /v1/organizations/workspaces/{workspace_id}/rate_limits/{rate_limit_id}, names the workspace first. The request is a POST and produces a `*anthropic.BetaWorkspaceRateLimit`. The Anthropic Go SDK names this beta method `client.Beta.Organization.Workspaces.RateLimits.Update`, with `anthropic.BetaOrganizationWorkspaceRateLimitUpdateParams` as its params type.

```go
// params is an anthropic.BetaOrganizationWorkspaceRateLimitUpdateParams
limit, err := client.Beta.Organization.Workspaces.RateLimits.Update(ctx, rateLimitID, params)
```